A typo in `config/` kept the replacement proxy from logging `mcp-proxy listening`. The developer of a wholesale bakery's order assistant notices that the old containers still answer Claude's lookups, so she considers leaving the mess until tomorrow.

Waiting is risky. In the no-gap Docker Compose change for an MCP tunnel in Claude Enterprise, both Compose projects run from one directory, and the first project reads the same files when it restarts. The faulty edit has to be undone or corrected immediately.

Before another attempt, she also removes the new project, in the shell where `NEW` holds its name:

```bash
docker compose -p "${NEW:?}" down
```

The same recovery applies to all three checks: the new proxy's log, the new tunnel client's log (`relay authenticated`, no `at capacity` line), and the test tool calls from Claude.